The markdown template format in the legal-response skill of Anthropic's Legal Productivity Plugin opens with a header giving the template name, category, version, last reviewed date and approver:

```markdown
## Template: {{template_name}}
**Category**: {{category}}
**Version**: {{version}} | **Last Reviewed**: {{date}}
**Approved By**: {{approver}}
```

Seven headed parts follow in order: Use When, Do NOT Use When (Escalation Triggers), Variables, Subject Line, Body, Follow-Up Actions and Notes. Variables is a table with columns for the variable, its description and an example.